**Filters listed by testdino-runs**

The `testdino-runs` skill, in the TestDino plugin of the GitHub repository anthropics/claude-plugins-community, includes a list of common filters taken from the TestDino docs. There are nine:

- branch
- time interval
- author
- commit
- environment
- status
- browser
- error category
- tags

Filtering runs is one of the skill's stated uses, alongside inspecting runs, listing failed or flaky tests and debugging a failing testcase.